`"2025-01-01T00:00:00+00:00"` shows the shape that date-and-time values must have when platform settings are written in TRES Finance: an ISO 8601 timestamp that includes a timezone, here `+00:00`. The tres-settings-management skill in the TRES Finance plugin for Claude Code states this as a requirement. It covers DateTime arguments such as `minLastSyncedAt` when they are passed to the `setPlatformSettings` mutation of the TRES MCP GraphQL API.